**Q: Agents on our self-hosted Claude Managed Agents server keep fetching huge pages. Any way to cap how much gets read?**

Use `web_tools.max_content_tokens`. It limits how many tokens of each fetched page the model reads, so the cap is counted per page. Add it to the server's web tool settings and apply the change, and it then holds for every agent on that server. One side effect to know about: adding this setting also turns on web tools, meaning `web_search` and `web_fetch`, if they were still off. The server will also refuse to save an agent that conflicts with its server-wide web tool limits.